Company, people and funding queries against PrivCo's private-company intelligence go through Model Context Protocol (MCP) tools whose names match the pattern `mcp__privco-data-mcp__*`. So that Claude uses these tools the right way for such queries, the PrivCo Data plugin in the Claude marketplace ships a dedicated skill alongside them. That skill is named privco-mcp-search.